**`metadata` in `session.updated`**

`metadata` on a Managed Agents `session.updated` event (beta, Claude API) is the session's full metadata bag after an UpdateSession request, a map of strings. It is present only when the update set non-empty metadata. The field is absent in two cases: when metadata was unchanged, and when it was cleared to empty. An abridged event after an update that set metadata:

```json
{
  "type": "session.updated",
  "metadata": { "team": "support", "ticket": "4821" }
}
```